**Protocol era in the MCP Inspector**

Protocol era is a setting that the MCP Inspector, a debugging tool for Model Context Protocol servers, keeps for each server. It has two sides: legacy means MCP as it was before the 2026-07-28 revision, and modern means MCP as of that revision, which changed the protocol substantially. The era is independent of the transport, so one HTTP URL can be inspected as a legacy server or as a modern one. Several Inspector tabs render different UI and different traffic according to the era in effect.